**Q: I'm new to Anthropic's claude-for-legal repository. Is there anything in it that will write a PTO or remote work policy for a company with staff in several states?**

Yes. The employment-legal plugin in the GitHub repository anthropics/claude-for-legal has a skill called `policy-drafting`, invoked as `/policy-drafting`. It drafts an employment policy and adds state supplements where the law differs across the company's jurisdictional footprint, meaning the states and countries where it has employees.

The skill takes a policy topic as its argument, for example 'remote work', 'parental leave' or 'PTO'. It is meant for requests phrased like "draft a [topic] policy", "we need a policy on" or "update our [topic] policy", and for cases where a user names a policy gap.